**`MCP_TIMEOUT` and the permission prompt server**

`MCP_TIMEOUT` sets Claude Code's per-server MCP connection timeout, which is 30 seconds. When a run uses `--permission-prompt-tool`, Claude Code waits up to that long, before the first prompt, for the server providing the tool to connect. Raise `MCP_TIMEOUT` if the server takes more than 30 seconds to start. Before v2.1.206, startup didn't wait for the connection to finish, so a healthy server that started slowly also triggered the `MCP tool ... (passed via --permission-prompt-tool) not found` error.